**The "Turn off new look" entry in the Claude Code VS Code extension**

**Turn off new look** is an entry that can appear after you type `/` in the prompt box of the Claude Code VS Code extension. Its presence shows that the current VS Code window has New Look on. New Look is the extension setting, `claudeCode.newLook`, that changes the design of the chat panel and the sessions list. The check reports on the window in which you typed the `/`.